**Q: Can a Claude Managed Agents coordinator make up its own helpers on the fly, and if so, what model and tools would they get?**

It can, and by default it's allowed to. These helpers are called inline agents: the coordinator (the delegating agent in a beta multiagent session) defines them itself and hands them work. They run on the coordinator's model with all of its tools, so they are neither cheaper nor more narrowly equipped than the coordinator.

`subagents.inline_agents` governs this, and it's on unless disabled. To hold the coordinator to the agents you listed, write this inside the `multiagent_20261001` block (Python):

```python
"subagents": {
    "type": "enabled",
    "predefined_agents": [reviewer.id],
    "inline_agents": {"type": "disabled"},
}
```

When dynamic workflows are on, do the same under `workflows`, listing those workers in `workflows.predefined_agents`.